**Q: I'm using Claude Science in the new beta version of projects. Where are the notebook and the Reviewer?**

In the new version of projects (beta), both are in the thread's menu. Open that menu, select **Claude Science** (or **More**), and then choose **Notebook** or **Review**. **Notebook** shows the code that Claude has run with Claude Science step by step, with its results and figures. **Review** runs the Reviewer, which has Claude check its work after it has run code. In a regular chat, the locations differ: **Notebook** is the book icon at the top of the chat, and the Reviewer runs from the chat's activity panel.